**Header and return value of Archive Service Account**

Archive Service Account, the Claude API endpoint `POST /v1/organizations/service_accounts/{service_account_id}/archive`, accepts a header named `anthropic-version`. The header is a string and is optional; an example value is `2026-10-21`. On success the endpoint responds with HTTP 200 and a `ServiceAccount` object, which describes a named non-human identity within the caller's organization.

```
anthropic-version: 2026-10-21
```